Someone looking for a present can describe the recipient, state a budget, and receive real products sold by major retailers. The plugin that offers this is Gift Finder by Supraise, whose stated aim is to "Find the right gift for anyone". It appears among the plugins in the Claude marketplace, and its page is claude.com/marketplace/plugins/gift-finder-by-supraise.